**One API, several ways in**

The REST endpoints of Claude Managed Agents (beta) sit at the bottom of the stack, and both the SDKs and the Anthropic CLI are built to drive them. A developer can therefore call `client.beta.agents.create` from Python or TypeScript, send HTTP requests directly, or use the CLI. For the specific job of defining agents and environments, most users should write the definitions as files, keep those files under version control, and sync them with the CLI command `ant apply`.